A dental clinic network is handing its appointment-booking agents to a new operations hire, who wants a one-page inventory of what controls warning emails and which values someone must type in.

A self-hosted Claude Managed Agents server sends these emails through risk detection, which writes when a daily check finds new high-risk sessions or when it pauses an agent. Seven settings are involved:

| Setting | Default |
| --- | --- |
| `mail.host` | None |
| `mail.port` | `587` |
| `mail.from` | None |
| `mail.recipients` | None |
| `mail.username` | None |
| `mail.password` | None |
| `console.url` | None |

The port is the single value that the server fills in. The other six stay empty until someone sets them, and `mail.host`, `mail.from` and `mail.recipients` are the required ones. On Docker Compose and Kubernetes, the password goes in the environment and the rest go in the settings file.